**I've learned the Compliance API endpoints and can call them all. Doesn't that mean the integration is basically designed?**

Knowing the endpoints leaves three choices open, because they are independent of the endpoints themselves. A production integration with Anthropic's Compliance API has to settle:

1. **Feed consumption.** Read the Activity Feed by window polling, bounded by `created_at.gte` and `created_at.lt`, or by cursor-driven incremental reads that persist a cursor between requests.
2. **SIEM correlation.** Decide how the output lines up with events in your security information and event management (SIEM) system, for example by joining `actor.user_id` to your identity provider's stable user identifier.
3. **Long-term storage.** Decide where long-term copies of activity and content live.